The `matcher` on a Claude Agent SDK hook entry is optional. It normally holds a pattern tested against the event's target, such as the tool name. Omit it, and the callback triggers without filtering by tool name. Python writes this as `HookMatcher(hooks=[global_logger])`, and TypeScript as `{ hooks: [globalLogger] }`, where the logger is a callback you define. The Python form on the event that fires before tool calls:

```python
options = ClaudeAgentOptions(
    hooks={"PreToolUse": [HookMatcher(hooks=[global_logger])]}
)
```